**Q: Prefix check fails on turn two. I never edit history; I only persist what the user typed. Ideas?**

Compare what you sent with what you saved. If your code added context to the message on the way out, such as a branch name or the date, and you stored only the user's words, the rebuilt history no longer matches. The second Claude API request then sends something different ahead of the same thinking.

On models with preserved thinking, such as Claude Sonnet 5.6 or Claude Haiku 5.5, a changed earlier message can make the thinking after it invalid, which fails the prefix check and can produce a 400 error. Store any context that your code adds together with the message it was added to, and resend both.